**Q: The runner hands my wrapper the user's email already, so I can mint cloud credentials based on it, right?**

Don't use it for that. On a Claude Code self-hosted runner (public beta, Team and Enterprise plans), `CCR_SESSION_ACCOUNT_EMAIL` holds the session creator's email, but the runner extracts it from the session token's `act.email` claim without verifying the signature. That makes it suitable for labelling, such as commit trailers. When the email gates credential issuance, verify the token and read the claim from it instead.

Also plan for the variable being unset, which happens when the token carries no creator email, for example in sessions created by your organization's service identity. Treat the value as personally identifiable information.